**Quieting Claude in a single thread**

Sometimes only one thread needs Claude to hold back, while the rest of the channel should carry on as before. Inside that thread, post:

```
@Claude only respond when I @-mention you.
```

The message has to be sent in the thread it is meant to quiet. Claude Tag also offers a short command for this purpose: `!mute` in the thread quiets just that thread, and `!unmute` undoes the mute.